# Design note: one script shared by several Claude Code hook events

A team wants a single check script registered on several Claude Code hook events, exiting 2 whenever a check fails. Exit code 2 signals "stop, don't do this," yet the event decides the outcome: some actions can still be blocked, and others already happened or can't be prevented. This note records what each planned event does.

**`ConfigChange`.** Exit 2 blocks the reload that follows the change. The exception is `policy_settings`, which the script can't hold back this way.

**`Elicitation` and `ElicitationResult`.** Both are nested inside MCP tool execution. On `Elicitation`, exit 2 declines the request and no dialog appears. On `ElicitationResult`, it blocks the response and the action becomes decline.

**`WorktreeCreate` and `WorktreeRemove`.** These react to every non-zero exit code. A script that exits 1 makes worktree creation fail just as exit 2 does. Removal fails on any non-zero code if the directory still exists afterward. The script therefore can't use exit 1 as a harmless warning here.

**`SessionStart`, `SessionEnd`, `SubagentStart`, `CwdChanged`, `FileChanged`, `PostCompact`, `PostModelSwitch`.** None can be blocked, and exit 2 shows stderr to the user only. For synchronous `SessionStart`, `SubagentStart`, and `PostModelSwitch` hooks, work proceeds and the text appears under a `<hook name> hook failed` notice in the terminal transcript, or in the subagent's transcript for `SubagentStart`. Treat these registrations as reporting, not enforcement.

**Constraint.** The script shouldn't set `continue: false` while exiting 2 without checking that combination first, because the result can differ from the event's usual behavior.